Connecting MCP servers to Claude Code in a GitHub Actions workflow can be done by pointing to a JSON file such as `"path/to/mcp-config.json"` or by quoting the JSON directly in the step. With `anthropics/claude-code-base-action`, the Claude Code Base Action, either form is handed over in the `claude_args` input as the value of the `--mcp-config` flag. The inline version wraps the JSON in single quotes:

```yaml
- name: Run Claude Code with inline MCP config
  uses: anthropics/claude-code-base-action@beta
  with:
    prompt: "Your prompt here"
    claude_args: >-
      --mcp-config '{"mcpServers":{"server-name":{"command":"node","args":["./server.js"],"env":{"API_KEY":"your-api-key"}}}}'
      --allowedTools "Bash(git:*),Read,Glob,Grep"
    anthropic_api_key: ${{ secrets.ANTHROPIC_API_KEY }}
```